**Two servers use variables, and only one starts**

Aiko maintains tooling for a university research lab. She defined two local MCP servers in Claude Code's `managed-mcp.json`. One passes a token through an environment variable placeholder, and the other builds its program path from a placeholder. On lab machines where Claude Desktop restricts local servers, only the first one runs.

The position of the `${VAR}` placeholder decides the outcome. Claude Desktop v3.1623.4 (2026-10-22) changed two managed configuration settings: `isLocalDevMcpEnabled` set to `false`, and `allowedPluginMcpServers`. Under them, a local MCP server from `managed-mcp.json` that uses `${VAR}` only in its `env` values ran. One with a variable in its command or arguments was still stopped.

Aiko writes the second server's command and arguments out literally, keeps any variables in `env`, and confirms that the lab machines have v3.1623.4 or later.